**Q: I've used `AnthropicMultiModal.complete()` before, where I pass the prompt and images on each call. With LlamaIndex's `MultiModalLLMCompletionProgram`, do I pass them when I run it too?**

In the Claude Cookbook's LlamaIndex multi-modal notebook (Python, March 8, 2024), they go in earlier. The images and the prompt are given to `from_defaults` at construction time, as `image_documents` and `prompt_template_str`. Running the program is then a call with empty parentheses:

```python
image_documents = SimpleDirectoryReader(input_files=["ark_email_sample.png"]).load_data()

llm_program = MultiModalLLMCompletionProgram.from_defaults(
    output_cls=TickerList,
    image_documents=image_documents,
    prompt_template_str=prompt_template_str,
    multi_modal_llm=anthropic_mm_llm,
    verbose=True,
)

response = llm_program()
```

`TickerList` is the Pydantic output class and `anthropic_mm_llm` is an `AnthropicMultiModal` instance.